# Decision guide: which model and prompt style for Text to SQL with Claude?

The Claude Cookbook guide "Text to SQL with Claude" (September 23, 2024) recorded one evaluation of two older models under four prompt styles. *Basic* is the plain prompt, *few-shot* adds example question-and-SQL pairs, *chain-of-thought* (CoT) asks for reasoning before the SQL, and *RAG* retrieves the relevant schema entries from a vector database.

| Prompt style | Claude 3 Haiku pass rate | Claude 3.5 Sonnet pass rate |
|---|---|---|
| Basic | 83.3% | 88.9% |
| Few-shot | 77.8% | 94.4% |
| CoT + few-shot | 88.9% | 100% |
| RAG + few-shot + CoT | 88.9% | 100% |

**If consistent correctness matters most:** Claude 3.5 Sonnet passed more reliably in that run, at the price of more latency, cost and token usage than Claude 3 Haiku.

**If speed and spend matter most:** note that every added technique increased latency, tokens and cost for both models. Between the basic prompt and the full RAG + few-shot + CoT prompt, Claude 3.5 Sonnet's average latency went from 1887 to 4614, its average tokens from 309 to 984, and its cost from 0.020 to 0.050.

**If you assume examples always help:** Claude 3 Haiku scored lower with few-shot alone (77.8%) than with the basic prompt (83.3%).

**Before deciding:** these figures are hardcoded from that single run and do not describe current models. They were produced with Promptfoo, an open source LLM evaluation toolkit, which the guide configures in `evaluation/promptfooconfig.yaml`. Execute `promptfoo eval` to measure the models you are considering, then `promptfoo view` to inspect the results.